At a game studio, a producer keeps a spreadsheet that maps each Claude project to the title it supports. The sheet goes stale whenever a team moves to another game, so a tools programmer wants the label to live on the project itself and be updated from code.

Project tags do this, and the Claude Admin API exposes them in beta with the header `ce-project-tags-2026-10-09`. Two endpoints act on a single project, both under `https://api.anthropic.com/v1/organizations/apps`:

```
GET  /projects/{claude_project_id}/tags   Get Project Tags
POST /projects/{claude_project_id}/tags   Update Project Tags
```

Get Project Tags reads what the project carries now. Update Project Tags handles both kinds of change: setting tags and removing them. When a team switches games, the programmer's job can read the project's tags with the `GET`, compare them with the current assignment, and send the `POST` to the same path when something differs.